A paralegal in Daegu has a long list for the week: find earlier rulings on a dispute, draft a filing, boil down several long judgments, and answer an attorney's questions about a stack of documents. He asks which of these an AI assistant made for Korean lawyers covers.

According to Anthropic's case study, Law&Company's SuperLawyer uses Claude for five kinds of legal work: legal research and precedent analysis, document drafting and creation, case law summarization, document-based conversation, and regulatory compliance checking. His list maps onto four of them. Finding rulings is research and precedent analysis, the filing is drafting, the judgments call for summarization, and questions about the documents fit document-based conversation. Law&Company's aim was to automate routine document work so legal professionals could focus on high-value tasks.